**Stakeholder versions of an impact report**

Stakeholder versions are audience-specific editions of an impact report, requested from Claude in a follow-up prompt once the first draft exists. They keep a unified voice while shifting emphasis for each group of readers. An example request reads: "Create a foundation-focused version emphasizing measurable outcomes and cost-effectiveness, a donor version highlighting individual stories and community impact, and a board version with strategic insights and operational metrics." Claude tailors each of the three outputs to that description.